Three surfaces are named in a feature shutoff that Anthropic announced on December 21, 2026 for January 5, 2027: the Claude Code CLI, Claude Desktop, and VS Code. The change takes effect there when someone uses Claude Code through Anthropic's own API and apps, while Claude Enterprise in AWS Marketplace is the stated exception. What turns off on those surfaces is the experimental advisor, Claude Code's feature for getting a second model's input.